The design doc for a patent-search companion specifies Claude Fable 5.1, "on Foundry", with long research threads summarized automatically. When the infrastructure team provisions Microsoft Foundry (hosted on Azure), the plan stops adding up.

"Foundry" covers two hosting variants with different support for threshold compaction, the beta Messages API feature that summarizes older context at a token threshold. Microsoft Foundry (hosted on Azure) lists no Claude Fable model and no Claude Mythos model for it. Microsoft Foundry (hosted on Anthropic) lists Claude Fable 5.2, 5.1 and 5 along with Claude Mythos 5.2, 5.1 and 5.

The team can keep Claude Fable 5.1 and use the Anthropic-hosted variant, or stay on the Azure-hosted variant and choose a model listed there, such as Claude Opus 5.5 or Claude Sonnet 5.6.